**Why did Anthropic bother with outside testers for Claude in Chrome? Couldn't their own red team find the holes?**

Not all of them, according to Anthropic. In "Piloting Claude in Chrome," its post of August 25, 2025, the company said internal testing can't replicate the full complexity of how people browse in the real world. It named three things that in-house tests fail to capture: the specific requests people make, the websites they visit, and how malicious content appears in practice.

Anthropic also pointed out that the threat keeps changing. Malicious actors, it said, are constantly developing new forms of prompt injection attacks, in which instructions hidden in websites, emails or documents trick an AI into harmful actions without the user's knowledge.